# Meeting Minutes: Model Tier Review for a Bengali and German Help Chat

**Attendees:** product lead, backend engineer, quality lead.

**Item 1: number of bots.** The product lead asked whether Bengali and German customers need separate chatbots. The engineer said that a customer support chatbot built on Claude can be multilingual, with one bot serving customers across many languages. *Decision:* build one bot and insert the customer's chosen language into the system prompt.

**Item 2: eligible models.** The engineer confirmed that the language requirement removes no candidate, because every Claude model has multilingual support. Claude Sonnet 5.6 and Claude Haiku 5.5 remain on the shortlist.

**Item 3: basis for comparison.** The group agreed to compare the tiers by balancing multilingual quality against two factors, cost and latency. The quality lead presented zero-shot scores on Global-MMLU, a benchmark extending the MMLU test set to 42 languages, measured with adaptive thinking at the `max` effort level. Each score is a percentage of the same model's English score. Claude Haiku 5.5 scores 97.4% in German and 95.4% in Bengali, while Claude Sonnet 5.6 scores 98.8% in German and 98.0% in Bengali. She cautioned that these figures are for comparing languages within one model, not for ranking models, and that gaps under about 1 percentage point are within measurement noise.

**Item 4: evidence for the final choice.** The quality lead will define success criteria and build evaluations using general evaluation methods. Output quality will be measured in each supported language, with Bengali and German reported separately.

**Actions:** the engineer records cost and latency for both models, and the quality lead delivers per-language results for the next review.